**We're debating whether an extended prompt-cache lifetime is worth trying for our Claude API service. How do I put an upper bound on the benefit using our own traffic?**

Use your logged request timestamps. Sort them, count a hit for each request whose gap to the previous one is <= the cache TTL (the entry's lifetime, which reads refresh), and compute a hit rate. Repeat that simulation once for every cache TTL your platform offers. The difference between the durations is the ceiling for the longer-TTL lever on your real traffic. If nearly all your gaps already fit inside the shorter TTL, the two rates come out close and there is little to gain. Gaps falling between the two durations are what widen the difference.